# Leaving Claude Desktop on 3P: switch back, or delete?

Claude Desktop on third-party (3P) keeps its conversations on the device. Someone who is done with 3P mode has several options, and they differ in what is lost.

**You only want standard Claude Desktop again.** Nothing has to be deleted. On the sign-in screen, click **Or sign in with Claude.ai**. In an organization that uses the Enterprise Admin Console, click **Return to Claude.ai sign-in** instead. Data stays where it is.

**You want to switch back and drop the 3P configuration that was authored locally.** Use the same sign-in option, and delete the `configLibrary/` directory.

**You want the 3P state gone from the device.** This calls for a full reset, and three questions come first:

- *Is there another copy of the conversations?* History lives only on this device, with the exceptions of SSH remote sessions and any export or copy that was made. Deleted history is unrecoverable.
- *Does the device also run standard Claude Desktop?* If so, `~/Claude/` and `~/.claude/` contain that mode's files alongside the 3P files, and deleting the folders takes both.
- *Should Code session transcripts go too?* A reset leaves them in `~/.claude/projects/`. You can delete that folder separately, but Claude Code in the terminal and standard Claude Desktop write their transcripts to the same place, so theirs would be deleted with it.

When the goal is just to change modes, the sign-in screen option avoids all three risks.